**Handover memo: who does what in our Claude Managed Agents setup**

Welcome to the project. Our Java service uses Claude Managed Agents, which the Anthropic Java SDK offers in beta under `client.beta()`. These notes explain how responsibilities are arranged.

We follow the recommended division into two planes. The *control plane* covers creating and updating resources, and the Anthropic `ant` CLI handles it. The *data plane* covers sessions, the runs that use a stored agent ID, and that part is our Java code.

In practice, our agent and environment definitions are files under version control, and `ant apply` syncs them. When you want to change the model, edit the system prompt or adjust the tool set, go to the agent's definition, because those three things are configured on the agent object. The SDK can also create agents and environments from Java, and that route is meant for cases where provisioning has to be programmatic.

Order matters on a clean install. No session can start until its agent exists, so agent creation comes first. In Java that step is `client.beta().agents().create()`. The session then identifies the agent in one of two ways:

- the plain ID: `.agent(agent.id())`
- the typed builder: `BetaManagedAgentsAgentParams.builder()...build()`

You will meet a second kind of identifier as well. An environment has its own ID, which Java code reads with `environment.id()` on the object returned by `client.beta().environments().create(...)`. You can recognize it by its shape, `env_...`. The agent ID is the one that belongs in `.agent(...)`.